A network administrator at a utility learns that equipment software she depends on has a flaw, and the vendor has no fix ready. She needs protection for the period in between.

TrendAI Vision One addresses that period. According to Anthropic's May 21, 2026 article on its cybersecurity partners, it uses Claude Opus-assisted vulnerability research to help enterprises across 185 countries identify exposure and mitigate risk through virtual patching, a mitigation used ahead of the vendor's own patch. Validated findings also flow into the TrendAI Zero Day Initiative for coordinated disclosure, helping protect at-risk systems up to 96 days before a vendor patch is available.

Rachel Jin, Chief Platform and Business Officer and Head of TrendAI, said: "As AI accelerates vulnerability discovery, the real challenge for defenders becomes remediation at scale."